**Q: I assumed the ActiveCampaign plugin for Claude could only help build new automations, not fix a broken one. Is that right?**

No, it handles both. The plugin's automation-builder component designs, troubleshoots and optimizes marketing automations. On the building side, it is meant for when a user wants to build workflows, set up triggers or create drip sequences, which are series of messages sent over time. On the repair side, its stated uses include debugging why an automation isn't working. A new workflow and an existing ActiveCampaign automation that has stopped behaving as expected both fall within the scope of automation-builder.